A dog grooming studio keeps a spreadsheet of its customers and their visits. Nadia, who runs the front desk, would like an AI tool to help her spot booking patterns, but she stops each time before pasting the sheet in because she doesn't know how to handle such information responsibly.

The Claude Academy course "AI Fluency for small businesses" addresses this with the Delegation-Diligence loop, a pairing of two of the four competencies in its 4D Framework. The course applies the loop to working with customer data. Learners practice data hygiene and privacy safeguards for sharing sensitive business information with AI tools, working on the kinds of tasks they face every day. Nadia will find the topic in the part named "The Delegation-Diligence loop," which has 1 lesson.